**The 200 response of `POST /v1/messages/count_tokens` (Claude API, beta)**

`POST /v1/messages/count_tokens` is the Claude API's beta endpoint for counting the tokens in a Message without creating that Message. A successful call returns HTTP 200 and a small JSON object:

```json
{
  "context_management": {
    "original_input_tokens": 0
  },
  "input_tokens": 2095
}
```

The `input_tokens` field holds the total number of tokens across the messages, system prompt and tools that were sent. The nested `context_management.original_input_tokens` field holds the count from before context management was applied. The `context_management` value can also be `null`. The numbers shown here are sample values.